**Can the API enforce `minItems: 3` from PHP?**

*I'm building a structured output class with the Anthropic PHP SDK. I heard `minItems` is enforced by the Claude API, so I figured any minimum array length would work. Is that so?*

No. In the `#[Constrained]` attribute (`Anthropic\Lib\Attributes\Constrained`), `minItems` counts as API-enforced, meaning sent in the schema, for exactly two values: 0 and 1. A minimum of 3 falls outside that, so don't rely on the API to guarantee three elements.

What you can express is "at least one element." Assuming `Address` is a class that implements `StructuredOutputModel`:

```php
#[Constrained(itemClass: Address::class, minItems: 1)]
public array $addresses;
```

Both arguments in that attribute, `itemClass` and `minItems: 1`, go to the API as part of the structured output schema.